**Fetching the roster first, then every expense report together**

An expense lookup in the mock team expense API needs an employee ID, so the list of employees has to be retrieved before anything else. In a recorded Claude API run, claude-sonnet-4-6 handled this in two steps: one response obtained the engineering roster with `get_team_members`, and the following response asked for the Q3 expenses of all eight engineers in a single batch. No model-written code called the tools. This was the traditional tool-calling baseline in the Claude Cookbook's November 24, 2025 tutorial on Programmatic Tool Calling (PTC), the feature that lets Claude call tools from code in the Code Execution environment.